**Q: Set `OTEL_EXPORTER_OTLP_METRICS_PROTOCOL=http/json` in my shell. Claude Code ignores it. Company laptop. Why?**

Check whether your administrator set `OTEL_EXPORTER_OTLP_PROTOCOL` in managed settings. That variable chooses the OTLP protocol for all telemetry signals, and when it comes from managed settings, Claude Code v2.1.217 or later removes each per-signal protocol variable that a developer set. Your metrics protocol variable is one of those, and `OTEL_EXPORTER_OTLP_LOGS_PROTOCOL` would be removed the same way. The removal happens at startup and leaves a warning in the debug log, which you can capture with `claude --debug-file <path>`.

Another possible cause: terminal sessions exporting to the Enterprise Admin Console's collector don't follow your protocol variables at all.